A typed loop over the beta browser toolset, written without the tool runner, handles the message history, Claude's browser calls and the results sent back. The Claude TypeScript SDK has a type under `Anthropic.Beta` for each. The history uses `BetaMessageParam`, the calls filtered from the response use `Anthropic.Beta.BetaToolUseBlock`, and the results use `BetaToolResultBlockParam`.

```typescript
const messages: Anthropic.Beta.BetaMessageParam[] = [
  { role: "user", content: "Open example.com" }
];
const results: Anthropic.Beta.BetaToolResultBlockParam[] = [];
```

For the history and results in Python, import `BetaMessageParam` and `BetaToolResultBlockParam` from `anthropic.types.beta`.